Sofia, an LMS administrator, has saved and switched on a developer key for Claude in Canvas LMS and wonders what to do with the ID it produced. The next stage of setting up the Claude LTI, the LTI 1.3 integration for Claude for Education, is installing it as an app in Canvas using that Client ID.

1. In Canvas, she goes to Admin -> Settings -> Apps.
2. She clicks "View App Configurations" and selects "+ App."
3. For **Configuration Type**, she chooses "By Client ID."
4. She inputs the Client ID generated for the Claude LTI developer key.
5. She clicks "Install" and refreshes the course page.

One stage remains after this: an administrator turns on Canvas in Claude for Education organization settings.